**Q: In the Anthropic Terraform provider, how do I control whether my agent can fetch links that came back from its own web searches?**

Set `server_tool_results` in the `anthropic_beta_agent` resource, which defines a Claude Managed Agents agent. Its full path is `tools.agent_toolset_20260401.configs.web_fetch.url_sources.server_tool_results`. The block decides which results from the `web_search` and `web_fetch` tools contribute URLs that may be fetched. It takes one of four options: `all`, which is the default, `none`, `only` or `except`. The last two hold a list of tools, and each name in that list must be "web_search" or "web_fetch".

Inside `url_sources`, this setting lets search results contribute URLs and leaves out fetch results:

```terraform
server_tool_results = { only = { tools = [{ name = "web_search" }] } }
```